**Acknowledge Work on Google Cloud (Anthropic managed)**

Acknowledge Work, the beta Claude API endpoint that confirms receipt of a self-hosted work item, is reached on Google Cloud (Anthropic managed) through a URL that contains the project and workspace. A gcloud access token serves as the bearer credential.

```bash
curl https://claude.googleapis.com/v1/projects/$ANTHROPIC_GOOGLE_CLOUD_PROJECT/locations/global/workspaces/$ANTHROPIC_GOOGLE_CLOUD_WORKSPACE_ID/invoke/v1/environments/$ENVIRONMENT_ID/work/$WORK_ID/ack \
    -X POST \
    -H 'Content-Length: 0' \
    -H 'anthropic-version: 2026-10-21' \
    -H 'anthropic-beta: managed-agents-2026-04-01' \
    -H "Authorization: Bearer $(gcloud auth application-default print-access-token)"
```

The pre-built environment worker in the SDKs and CLI makes manual calls to this endpoint unnecessary.